**Q: What happens when Claude Code needs docs for a library and they aren't in my repo?**

Claude Code can search the web. When it needs documentation or the latest API references, it can look them up for you, so it isn't restricted to the files in your project. This sits alongside its other abilities as an agentic coding tool: reading your codebase, editing files across the project, and running terminal commands. If a task involves an API whose current details matter, Claude Code can find the reference online as part of doing the work.